**`BrowserFormInputInput` and `BrowserFormInputValue` in the Claude Messages API**

`BrowserFormInputInput` is the input object of the browser toolset's `form_input` action in the Claude Messages API, which sets the value of a form element. It has three fields: `target`, of type `BrowserRefTarget` (a page element identified by reference); `value`, of type `BrowserFormInputValue`; and an optional `tab_id`. The type `BrowserFormInputValue` allows a string, a number or a boolean.

```
BrowserFormInputInput object
  target: BrowserRefTarget
  value: BrowserFormInputValue
  tab_id: optional string or null

BrowserFormInputValue = string or number or boolean
```